Joining a Zoom Video SDK session from an Android app calls for a session JWT token that the backend generates, while the app's SDK Key and Secret are kept on the server side. Values for `sessionName`, `userName` and role type have to be resolved before the app joins. These are the credential requirements according to the Video SDK Android 5-Minute Preflight Runbook, which ships with the partner-built Zoom plugin in Anthropic's `anthropics/knowledge-work-plugins` repository.